**Q: My niche is tiny. What happens if Anthropic's lead-finder skill can't find anywhere near its usual number of matching companies?**

You get the short list and a plain statement that it is short. The lead-finder skill in the Small Business plugin normally targets 40 to 60 companies, but it makes an exception for a genuinely narrow customer profile. Its example is a profile for which only 12 companies exist: Claude is told to deliver 12 and say so. In the skill's words, "A short honest list is fine." Padding the list with poor fits to hit a number is rejected because it destroys the ranking, which the skill calls the entire value of the deliverable.